**Q: One upcoming job needs an extra MCP server and a different skill. Is cloning the agent, or editing it and reverting afterward, my only route in Claude Managed Agents?**

There is a third option: override the settings for that session alone. Claude Managed Agents (beta, header `managed-agents-2026-04-01`) lets a single session override five agent fields without changing the stored agent:

- `model`
- `system`
- `tools`
- `mcp_servers`
- `skills`

Your case is covered by `mcp_servers` and `skills`. If you also override `model`, be aware that the override replaces the agent's `model` object in full, so the agent's `effort` isn't carried over; set `effort` inside the override's `model` object when you need a specific level. On Amazon Bedrock, some of this works differently.